**A ticket says "cancel every open order"**

If an agent reads a ticket instructing it to cancel all open orders and acts on it, untrusted input has steered the agent. To limit this outcome in the Claude Managed Agents beta, give the agent as few tools as possible, keep such input apart from tools with broad power, and have risky actions approved. In Managed Agents terms, these are the smallest tool set, untrusted input kept away from powerful tools, and approvals for risky actions.